Stagehands using a theater's lighting assistant get answers drawn from PDF fixture manuals and from cue notes typed as plain text. The developer wants manual references labeled with pages and note references labeled with positions in the text, and was about to search each quote by hand to find them.

Claude API citations already carry those locations. In the C# SDK, a `switch` on `citation.Value` separates the kinds. `CitationCharLocation` is for plain text documents and gives `CitedText`, `StartCharIndex` and `EndCharIndex`. `CitationPageLocation` is for PDFs and gives `CitedText`, `StartPageNumber` and `EndPageNumber`.

```csharp
foreach (var citation in text.Citations ?? [])
{
    switch (citation.Value)
    {
        case CitationCharLocation c:
            Console.WriteLine($"Cue notes, chars {c.StartCharIndex}-{c.EndCharIndex}: {c.CitedText}");
            break;
        case CitationPageLocation p:
            Console.WriteLine($"Manual, pages {p.StartPageNumber}-{p.EndPageNumber}: {p.CitedText}");
            break;
    }
}
```

Here `text` is a `TextBlock` from the `claude-opus-5-6` response, and citations must be enabled on each document sent.